Physics students get step-by-step hints from a homework helper running Claude Sonnet 5.5, and the team scores those hints with a quality eval. A patch changes how the app handles old turns so that history is no longer rewritten. The team wonders whether a clean request comparison is enough to merge.

It is not enough here. The patch targets preserved thinking, the Claude API check that invalidates `thinking` blocks after an edit to content already sent. Its attribution line, the edit printed by `prefix_diff.py` for the request pair where a conversation first broke, must clear first. When an eval exists and the fix is one of the behavior-affecting kinds, the eval is then re-run as well.

A fix that clears its line but moves the eval is recorded and reverted. The single exception is a fix made for safety, which is recorded without being reverted.